**`where it leads on disk could not be determined`**

The full Claude Code refusal reads `where it leads on disk could not be determined (a link on the way could not be examined, or the links do not resolve)`. It means Claude Code was unable to follow the path through to a final location on disk, for example because the symlinks on it form a loop. The operation is refused and doesn't run. Versions before v2.1.280 didn't show this refusal.